**Work that Claude carries over days or weeks**

Some goals are larger than any single message and unfold over days or weeks. Claude can pursue such a goal in a channel on its own, choosing what needs to be done and acting on it without being asked each time. Claude Tag calls this giving Claude a job, or standing responsibility, as distinct from answering messages one by one.